`client.Beta.Organization.Get(ctx)` fetches organization info in the Go SDK. It is the Go form of the Claude Admin API endpoint `GET /v1/organizations/me`. The verb differs between languages: Go names the method `Get`, whereas the Python SDK names the same operation `retrieve`.

```go
client.Beta.Organization.Get(ctx)
```

```python
org = client.beta.organization.retrieve()
```